**How do I turn down a member's request for a higher spend limit through the API, preferably without them getting an email?**

Use `POST /v1/organizations/spend_limit_increase_requests/{id}/deny` from the Spend Limits API, which declines a pending spend limit increase request. Your organization must be on Claude Enterprise, and your Enterprise Admin API key must have the `write:spend_limits` scope. Anthropic sends the member an email about the denial by default, and `suppress_notification` stops it. In the Python SDK:

```python
client = anthropic.Anthropic()

increase_request = client.beta.organization.spend_limits.increase_requests.deny(
    "slir_01AbCdEfGhIjKlMnOpQrSt", suppress_notification=True
)

print(f"id: {increase_request.id}")
print(f"status: {increase_request.status}")
```

After a denial the member may file a new request right away, since only a `pending` request blocks another one.